**Q: Arguments for `/demand-draft`?**

In the litigation-legal plugin of anthropics/claude-for-legal, the `/demand-draft` command, which drafts a demand letter from a completed intake, declares this argument hint:

```
argument-hint: "[slug] [--skip-gate] [--version=N]"
```

So there are three: a `slug`, a `--skip-gate` flag and a `--version=N` option. The slug is the name of the demand's folder, and the skill uses it to find the intake at `~/.claude/plugins/config/claude-for-legal/litigation-legal/demand-letters/[slug]/intake.md`. The skill writes its two files, `draft-v[N].docx` and `checklist.md`, to that same folder.